**`cost_down_proposals`**

`cost_down_proposals` is the list in the claude-for-manufacturing plugin's geometry estimate that holds ideas for making a part more cheaply. When it is present, `quote-build` places it on the internal sheet only. It never appears inside the customer quote, in any wording. The contract treats each proposal as an idea for the estimator and not as a change offered to the customer.

```yaml
cost_down_proposals:
  - { idea: "Rectangular bar 1.375 x 2.125 in instead of 2.5 in round", why: "Removes most of the profile roughing in op 20", what_it_would_change: "Material line and op 20 run time. Internal only — the drawing calls for MS-4140-BAR round" }
```